While renaming tools for a school's timetable agent, Mei changed one name in the agent's tool list and forgot the dict that maps names to her Python functions. A call arrived with no matching function, her loop ignored it, and the run sat still.

A Claude Managed Agents session that idles with `requires_action` stays paused until the application answers the custom-tool call. The gate loop in the Claude Cookbook's MongoDB Atlas fraud-review example covers this case: a call with no matching handler is answered with an error result rather than left unanswered. Here `call` is the `agent.custom_tool_use` event, `handlers` is the name-to-function dict, and `send` posts a `user.custom_tool_result`:

```python
handler = handlers.get(call.name)
result = (
    handler(call.input) if handler else {"error": f"unknown tool {call.name}"}
)
send(call.id, result)
```

The error text includes the unmatched tool name, which points Mei to the missing entry.